Per-message effort has a Claude Platform page separate from the general effort parameter page: `https://platform.claude.com/docs/en/build-with-claude/effort-per-message.md`. Effort is the parameter whose levels trade cost against quality, and the per-message request shape consists of a system message plus a beta header. The page states where that message must go, when a change takes effect, how long it holds, what errors and restrictions apply, and which platforms and models support the feature.